A systems administrator asked to host agent sessions wants to know exactly what runs on her machine and where she can add her own Docker options. The docker-memory demo in Anthropic's claude-quickstarts repository has two host scripts.

`start.sh` builds the image and then execs the poller, using the environment ID from `claude-lock.json` and the environment key from `.env`:

```sh
ant beta:worker poll --on-work on-work.sh
```

`on-work.sh` runs once per claimed work item. It reads the item's per-session `secret` off stdin and runs an attached `--rm` container with only that secret, returning when the container exits. It refuses any item that carries no secret. For her own flags, she sets `SANDBOX_DOCKER_RUN_ARGS`, which adds flags to the `docker run` command.